**Endpoints for `gateway_api_format: vertex`**

`gateway_api_format: vertex` is the manifest value that makes the Claude for M365 Office add-ins treat an LLM gateway as a native Google Cloud Vertex AI pass-through. Such a gateway must expose two endpoints, which differ only in their ending:

```
POST /projects/{project}/locations/{region}/publishers/anthropic/models/{model-id}:rawPredict
POST /projects/{project}/locations/{region}/publishers/anthropic/models/{model-id}:streamRawPredict
```

The `:rawPredict` endpoint sends a message and receives a complete response. The `:streamRawPredict` endpoint sends a message and receives a streaming response.